**Q: I'm new to this plugin and trying to picture the last step. What does the initiating-coverage skill actually build the final report out of?**

Task 5, called Report Assembly, writes and assembles the final DOCX equity research initiation report from the work products of the four earlier tasks. In the initiating-coverage skill of Anthropic's anthropics/financial-services repository, those inputs are:

1. From Task 1, the company research document of 6-8K words.
2. From Task 2, the Excel financial model with all 6 tabs.
3. From Task 3, the valuation analysis with a price target and recommendation.
4. From Task 4, a zip file of 25-35 PNG/JPG charts with a chart index included.

The skill lists each of the four as required.